`/wrap-up` is the companion skill in Anthropic's launch-your-agent repository, kept in `.claude/skills/wrap-up/`. It owns the close-out and status check for an agent built on Claude Managed Agents: it refreshes the overview page, recaps the primitives, shows the run log, offers tailored extensions and runs a hygiene sweep. It reuses the main skill's reference files through `../launch-your-agent/references/`. Phase 4 of launch-your-agent first finalizes NEXT-DIRECTIONS, the file of deferred upgrades, and then invokes `/wrap-up`.